**When do I send the user profile header on a message read?**

*Our Enterprise Admin API key on Claude Platform can read flagged messages that were sent with a user profile. To keep things simple, can I set `anthropic-user-profile-id` once as a default for all Safety Cases API reads?*

Don't set it globally, because the right value changes per message. With a key that can read user-profile messages, the beta Safety Cases API has two rules:

* **The message has a user profile.** Put that profile's ID in `anthropic-user-profile-id`. Omitting the ID returns a 404 error, and so does sending a different user profile's ID.
* **The message has no user profile.** Omit the header. A read that includes an ID returns a 404 error.

A fixed header would therefore break reads for every message except those sent with that one profile.